# Forum answer: "I added the browser toolset, but no browser opened"

**Question.** I put `browser_toolset_20260801` in my Messages API request and asked `claude-opus-5-6` to check a webpage. I got JSON with `stop_reason: "tool_use"` and nothing else happened. I also have my own `screenshot` tool in the request. Is something broken?

**Answer.** Your request worked. The browser use tool needs two things to start: the toolset entry in `tools`, alone or beside other tools, and a prompt whose task involves webpages. You supplied both, and the `tool_use` stop with one or more member calls is the expected reply. A member is one of the individual tools in the toolset, such as `navigate` or `read_page`.

The browser is yours to run. This is a client toolset, so nothing executes on Anthropic's side. You write an executor that carries out each call against your own browser automation, you send the results back, and you repeat until the reply is text for the user. If you only need to read a page you can point to, the web fetch tool is lighter, because the API runs it for you. The browser use tool also isn't currently available in Claude Managed Agents.

Watch your custom `screenshot` tool, because the browser toolset has a member with the same name. A browser call is tagged like this:

```json
{
  "type": "tool_use",
  "id": "toolu_01NRLabsLyVHZPKxbKvkfSMn",
  "name": "navigate",
  "toolset_name": "browser",
  "input": { "url": "https://example.com/docs" }
}
```

If your code switches on `name` only, a browser `screenshot` call could land in your custom function. Use `toolset_name` and `name` together as the dispatch key.